**Is the S&P Global plugin for Claude finished, or is more coming? I like the tearsheets but my team does a lot of other stuff.**

More is planned, according to its makers. The README for the partner-built S&P Global plugin, kept in Anthropic's anthropics/financial-services repository on GitHub, says: "We are actively building additional skills and plugins across a range of financial workflows." That README describes three pre-built skills: Tearsheets, Industry Transaction Summaries and Earnings Previews. The makers also say they would love to hear what would be most useful to users, so the other workflows your team runs are worth reporting. Feedback can go to commercial@kensho.com or into an issue in the repository.